`anthropic_beta_organization_webhook`, the Anthropic Terraform provider's resource for an organization-owned webhook endpoint, supports import. The `terraform import` command takes the resource address followed by the ID of an existing endpoint. In this example the resource is labeled `example_beta_organization_webhook`, and `<webhook_endpoint_id>` stands for the endpoint's ID:

```shell
terraform import anthropic_beta_organization_webhook.example_beta_organization_webhook '<webhook_endpoint_id>'
```